**Code review dispute: a colleague says that adding `--profile cma-server` to every `ant` call is enough to keep traffic on our self-hosted Claude Managed Agents server. Is he right?**

He isn't. The `cma-server` profile, which `cma-server-admin login` writes, doesn't guarantee where a request goes, whether you pass it with the flag or activate it. When `ANTHROPIC_BASE_URL` is unset, the `ant` CLI can send the request to `api.anthropic.com`, and every key, secret, or other piece of data in that request travels with it. The `ant beta:worker` commands are one example, because they ignore `--profile`.

Set the variable in the terminal that you keep for this server, using the URL from the login:

```bash
export ANTHROPIC_BASE_URL=https://cma.example.com
```

Keep passing the flag on other `ant` commands, because that selects your login.